**Archived a session with a workflow run open. My stream never showed the run ending. Where did the event go?**

It exists, but it is not delivered on the stream. In Claude Managed Agents (beta), when the server accepts an archive, each dynamic workflow run that is still open ends with `result.type: "stopped"`. After the archive, the run's `workflow_run.status_ended` doesn't arrive on the stream, and neither does the `phase_ended` event of any phase (a stage of the workflow) that was still open. List the session's events to read them.

Delete behaves differently. Once a delete is accepted, no `workflow_run` event reports the end of the session's runs, so a client that waits for one after deleting will never get it.